**Detecting the end of a Zoom RTMS stream**

When an RTMS stream ends, Zoom notifies the app with a webhook that names the finished stream in `rtms_stream_id`, along with `account_id`. The other identifier depends on the product. For meetings and webinars it is `meeting_id`, delivered in `meeting.rtms_stopped` and `webinar.rtms_stopped`. For Video SDK sessions it is `session_id`, and the Zoom plugin's RTMS webhooks reference shows that event, `session.rtms_stopped`, as follows:

```json
{
  "event": "session.rtms_stopped",
  "payload": {
    "account_id": "account_id",
    "object": {
      "session_id": "session_id",
      "rtms_stream_id": "stream_id"
    }
  }
}
```